A director who writes strategy memos every week is tired of AI drafts that could have come from anyone, and of retyping instructions about tone each time. Daniel Jacobson, Director of Product Management for Developer Products at HubSpot, addressed this first when Anthropic asked what advice to give teams starting with Claude Cowork: "build skills, not prompts." A skill holds reusable guidance so it need not be re-prompted each time. Jacobson wrote a memo-writer skill that captured Jacobson's voice and decision frameworks. The first memo Jacobson asked Claude to write was generic; the hundredth, written with that skill, was 70% there. Jacobson's reasoning was that "Skills compound. Prompts don't." It was the first of three things Jacobson said made Cowork work for the team.